**Reading a linked customer's usage from server code**

An app using Linked billing in Claude Platform OAuth (beta) may want customer usage in its own back end, not only on the User profiles page of the Claude Console. The numbers it can fetch are broken out by user profile, the profile that the app created to link each customer. Requests billed to the customer and requests paid by the app's organization are both included, matching the Console. The tool for this is the Usage and Cost Analytics API.